A wholesale bakery has an agent that drafts flour and butter orders. To save itself a backend, the team lets the agent's own scripts call Claude directly from the locked-down machine where they run, and some of those requests come back refused.

The agent runs on Claude Managed Agents, which is in beta and uses the header `managed-agents-2026-04-01`. Its scripts execute in a cloud sandbox with `limited` networking. The Claude API rejects some calls that come from such sandboxes, so code there cannot count on making every Claude API call.

The way to keep a rejected call working is to move it out of the sandbox. The bakery should find the affected calls in its sandbox code and make them from outside. Before December 14, 2026, the API accepts many of these calls, so the move belongs before that date.